**Three checks for an instant join failure**

The meeting credentials, the state of the SDK and the timing of a token are the three things to examine when a React Native app's attempt to join a Zoom meeting fails at once. In practice, the developer validates the format of the meeting number along with the password, confirms that the Zoom Meeting SDK had already initialized successfully, and looks at the JWT (JSON Web Token) validity window. The Zoom plugin in the anthropics/knowledge-work-plugins repository gives this advice in its troubleshooting guide, under the entry for `joinMeeting` failing immediately.